**Q: My read is that Claude Tag changed how Firecrawl passes work between people, beyond producing pull requests. Does the company see it that way?**

Yes. Eric Ciarla, Firecrawl's cofounder and Chief Growth Officer, said of Claude Tag, Anthropic's agent for team channels: “A teammate can start an investigation in Slack and leave the working context visible for someone else to steer. The AI session can become part of a team handoff.”

Anthropic's case study gives a specific result: Firecrawl's support engineers now take their own tool requests to a merged fix in a single thread. Before Claude Tag, those requests added one more handoff before a customer got an answer.